**Blocked-user count on Apps gateway admin**

The **Apps gateway admin** page, which members of a Claude apps gateway's `admin_groups` reach from Claude Desktop's account menu, shows how many users a spend limit is blocking now. A click on the number lists those users. The count requires Claude Desktop 20.10192.0 or later and a gateway version that supports it.